Before automating organization webhooks on Claude Platform with OAuth, find out which workspace the `org:admin` token is bound to. The Default Workspace is fine, and so is no workspace at all. Any other binding shuts the token out of the webhook endpoints, even though on the rest of the Admin API it isn't confined to that workspace. An Admin API key is the non-OAuth option. The endpoints affected are those at `/v1/organizations/webhooks`.